Half of the draft that a surf school's developer wrote for Claude explains how calendars, time zones and CSV files work. Only the last third covers the school's own rules, such as which beaches suit beginners and how many students one instructor takes.

For an Agent Skill on Claude Platform, the default assumption runs the other way: Claude is already very smart, so the Skill should add only context that Claude doesn't already have. The developer can go through `SKILL.md`, the Skill's instruction file, and challenge each piece of information with three questions:

* "Does Claude really need this explanation?"
* "Can I assume Claude has this information?"
* "Does this paragraph justify its token cost?"

A primer on CSV files does not survive these questions. The school's beach list and instructor ratios do, because they are particular to that business.